**I just made my first scheduled deployment in Claude Managed Agents and I'd love to look at it in the browser. Where do deployments show up, and can I jump straight to mine?**

Start with the Console's deployments list, which also includes a cron builder. The CMA API reference in the launch-your-agent Claude Code skill gives this address and marks it as documented:

```
https://platform.claude.com/workspaces/<workspace>/deployments
```

A deployment you have created follows the same pattern, with its id on the end:

```
…/deployments/<DEPLOYMENT_ID>
```

The reference treats the two links with different confidence. The link to a single deployment carries the note "same pattern — confirm on first click", so check that it opens the right page the first time you use it.